# Provenance of machine hours in the `quote-build` skill

Claude for Manufacturing is an Anthropic plugin in the GitHub repository anthropics/claude-plugins-official, described in its README as a reference implementation that is not actively maintained. Its `quote-build` skill includes a reference file, `hours-ladder.md`, built on one rule: every machine hour on the internal quoting sheet states its origin.

The file justifies the rule with an example. An estimator who sees "op 20: 9.5 min/pc" has no way to know whether the figure was read from a current routing or generated by Fusion using library feeds, yet one of those merits far more trust than the other.

To make trust visible, the skill sorts sources of hours into a ladder of four rungs, strongest first:

1. Routing
2. Closed-job actuals
3. Geometry-derived hours
4. First principles

An operation's basis is the highest rung available for it. Any other rung that exists is printed next to the basis as a cross-check.

The bottom rung holds whatever fails to qualify higher up: library feeds, the routing of a similar part, the estimator's own judgement, or a feature-path calculation that lacks cutting data. A rung 4 figure always says what would firm it up, for example "a current routing, or plant SFM for 4140 with a 0.5 in carbide end mill", and it is never shown as more solid than it is.

For each operation the internal sheet records the rung, the path, the cutting-data basis, setup and run as separate figures, a range, and the variance against every other existing source. All of this stays internal. The quote that goes to the customer carries prices and none of this detail.